**Getting back into a worktree from VS Code**

To continue Claude Code work that was happening in a git worktree (a separate checkout on its own branch), reopen the conversation in the VS Code extension. The same return happens when the extension restores the conversation following a window reload. This works only for a worktree that is still on disk and that Claude Code made under `.claude/worktrees/`. If you want the worktree in a new VS Code window, look for the worktree banner in the chat panel and click the button labeled **Open** or **Open worktree**.